`webinar:delete:poll`, `webinar:update:survey` and `webinar:update:livestream_status` are granular OAuth scopes for three Zoom webinar endpoints, as listed in the Zoom plugin's granular-scopes reference in Anthropic's knowledge-work-plugins repository. The first belongs to Delete a webinar poll, the second to Update a webinar survey and the third to Update live stream status. Besides the base form, each scope has an `:admin` variant and a `:master` variant.